**Running on AWS, Google Cloud or Foundry: is fast mode fallback supported?**

On AWS, the answer is yes for Amazon Bedrock, Amazon Bedrock (bedrock-runtime) and Claude Platform on AWS. Google Cloud users are covered under both the Anthropic managed and the Google managed versions of Claude Models on Google Cloud. Microsoft Foundry and the Claude API complete the list. All seven carry stable status for fallback with fast mode, which combines fast mode requests with a retry on another model after a refusal.